**The Claude ecosystem for financial services: components and controls**

Anthropic's guide to Claude for the financial industry describes the Claude ecosystem for financial services as spanning four kinds of component:

1. Connectors.
2. Plugins.
3. Partner MCP apps, where MCP stands for Model Context Protocol.
4. Ten pre-built agent roles, which cover both front-office and back-office work.

The plugins are public. Anthropic releases the finance plugins that the guide covers as open source, and it publishes them in a GitHub repository for financial services plugins.

A shared set of controls sits beneath all four components. Anthropic says that the entire ecosystem runs on "the enterprise controls regulated firms require." The claim applies to the connectors, the plugins, the partner MCP apps and the agent roles alike, not to a single one of them. Five controls are named:

- SSO, which is single sign-on
- SCIM, the System for Cross-domain Identity Management
- Audit logs
- Custom data retention
- ISO/IEC 42001:2023 certification

Anthropic introduces this list with the word "including," so the five items are examples of the enterprise controls and are not presented as the complete set.

For firms that want to explore how Claude fits their business, the guide names two routes. One is the Claude for Financial Services page, a high-level overview of how Claude helps financial institutions improve how they serve markets and manage risk. The other is the firm's Anthropic account team, reachable at sales@anthropic.com.